**Q: Users of our research tool refine a brief with Claude Fable 5.2 for a few quick turns, then hit "run" and walk away. Can those two phases get different amounts of thinking?**

Yes. Effort, the setting that controls how much the model thinks, can change within one workflow. You could plan and iterate at `medium`, then raise effort for the long, unattended part.

To switch within a conversation and keep the prompt cache, use per-message effort. It is a beta feature enabled with the `mid-conversation-output-config-2026-07-01` header, and it isn't available on every platform, so confirm that yours supports it. Where it isn't available, set a new top-level `effort` value on the next request, which can invalidate the cached messages.